**STS tokens and projected tokens: the two AWS routes to the Claude API**

STS `GetWebIdentityToken` and the Kubernetes-projected service-account token are the two ways an AWS workload obtains the identity token that Workload Identity Federation (WIF) exchanges for Claude API access. The first is an API call made with the workload's AWS credentials. It is the recommended path, and it covers Lambda, EC2, ECS and EKS. The second is a file that an EKS workload reads straight from disk, with no STS call. That route has two fewer AWS configuration steps, but nothing outside a pod can use it.